**Q: What does each containment line in an ncr-writeup NCR include, and does it wait until we know the cause?**

It does not wait. The ncr-writeup skill in Anthropic's Claude for Manufacturing plugin says containment happens before anyone knows the root cause, and that "the point is to stop the bleeding." For each location in the nonconformance report (NCR), Claude is told to recommend an action and leave the owner blank for assignment. Every entry also carries an `urgency` with one of three values: `immediate`, `same_day` or `routine`. The containment table is sorted by that urgency, not by where the parts happen to be easiest to find.